**From a code review thread:** My teammate catches the oversized transcript failure in our Claude Compliance API client with `if "too large" in message`. It passes tests. Should I approve it?

**Answer:** Request a change, because the message might be reworded. Matching on `error.type` fails too, since `invalid_request_error` is shared with the other 400 responses. The reliable marker is `error.details.error_code`, which holds `transcript_page_read_limit_exceeded` for this error. In Python, given the status and parsed JSON body:

```python
details = body["error"].get("details") or {}
too_large = (
    status == 400
    and details.get("error_code") == "transcript_page_read_limit_exceeded"
)
```

Only `GET /v1/compliance/apps/sessions/local/{session_id}/messages`, which reads transcripts of sessions that run on users' machines, returns this error, so the check matters only on that call.